# Anatomy of a command: redeploying an MCP tunnel on Docker Compose

On Docker Compose, a Claude Enterprise MCP tunnel runs a proxy container (`mcp-proxy`) and a tunnel client container (`tunnel-client`). After you edit files in `config/`, one chained command, run in the install's deployment directory, puts the edit into effect:

```bash
docker compose stop tunnel-client &&
  docker compose up -d --force-recreate mcp-proxy tunnel-client &&
  sleep 5 && docker compose logs mcp-proxy
```

**`stop tunnel-client`** begins the shutdown. While stopping, the tunnel client accepts no new requests and allows calls already open as much as 60 seconds to finish.

**`up -d --force-recreate mcp-proxy tunnel-client`** creates both containers again as a pair. Restarting only the proxy is unsafe, because doing so can cut calls that are open.

**`sleep 5 && docker compose logs mcp-proxy`** waits five seconds and prints the proxy's log. Look for `mcp-proxy listening`. If the line is missing, take the host out of service with `docker compose stop tunnel-client`, fix the error, and run the entire command again from the start.

One check lies outside the chain. The output of `docker compose logs tunnel-client` must contain `relay authenticated` and must not contain an `at capacity` line. Any other result points to a tunnel client error that needs diagnosis.

This sequence has a cost: a gap in service. From the stop until the open calls have ended and the replacement tunnel client has connected, the host takes no new requests. A separate no-gap procedure avoids this by starting a second Compose project from the same directory before the first one stops, provided the install meets that procedure's conditions.